**Q: I'm new to these banking plugins, and I'd like to understand how process-letter is organized before trying it. What steps does it lay out?**

A: Five steps make up the workflow of the process-letter skill, which belongs to the Investment Banking plugin in Anthropic's anthropics/financial-services repository. Step 1 is to determine the letter type. Step 2 covers drafting the initial process letter or the instructions for an indication of interest (IOI), the first-round submission from buyers. Step 3 deals with the final bid or second round letter. Step 4 is the management meeting invitation. Step 5 produces the output, a Word document (.docx). All of this serves sell-side M&A processes.